The Knowledge Work marketplace comes added by default in Claude, but it isn't permanent. It can be taken out in the same way as a plugin marketplace you added yourself, such as Legal, Financial Services or one from a Git repository. Locate the marketplace in the Plugins section of Customize and open the menu button in the right corner, where the option you need is "Remove."